A vendor of a coding assistant has Anthropic's approval to let customers use Claude with safety data stored in a vendor-held or customer-held bucket. Its developers are about to create the bucket and workspaces. One of them points out that users type whatever they like into the assistant and receive free-form answers, and wonders whether the approval stretches that far.

It might not. The feature is Enterprise Frontier Safeguards (EFS), in beta for customer traffic on Claude Platform, and a product with open-ended prompts and open-ended output is called promptable. Only some approved companies can offer EFS for a promptable offering.

A vendor that is unsure should ask Anthropic before starting the setup. The contact is its Anthropic account team or, for a company without one, the Anthropic sales team at https://claude.com/contact-sales.